**Q: How does Anthropic's `k12-lesson-differentiation` skill figure out which earlier math concept my below-level students need to build from?**

Its math reference gives Claude a three-step fallback chain and says to stop at the first step that yields a result. Step one is a lookup in the Learning Commons Knowledge Graph using the teacher's standard code. Step two is a partial match, in which the closest Common Core (CCSS) prerequisite is presented as a proxy because the teacher's framework has no exact equivalent. Step three applies if no CCSS analog exists. Claude then describes the prerequisite as a concept in plain language, in this form: "Prerequisite concept: [description] — specific standard not available for this state framework."